The Legal Builder Hub cold-start interview (anthropics/claude-for-legal) maps a user's profile to a starter pack, the first set of skills it recommends. Two of these packs include lpm-skills. For an in-house commercial lawyer in tech, the pack is the commercial-legal plugin plus lpm-skills for matter intake and scope control. For a litigator at a firm, the pack is the litigation-legal plugin plus lpm-skills for matter planning and budget.